**HIPAA and ZDR eligibility of GitHub access, side by side**

GitHub access in Claude Managed Agents (beta) is marked not eligible under both data handling categories, HIPAA and zero data retention (ZDR). The HIPAA status applies to all Managed Agents sub-features. The ZDR status has a single exception, which is self-hosted Managed Agents under Legacy ZDR.